A U.S. start within a few weeks, followed by wider availability over the following months, was the rollout schedule that Anthropic gave for an Amazon product using Claude. Anthropic stated the schedule as a plan for the future, in the same announcement in which it said that Claude models help power the product. That product was Amazon's Alexa+.